Time, not a tally, decides whether repeated failures shut off a Claude Managed Agents (beta) webhook endpoint. Consider a handler that intermittently fails on one event while answering 200 to others. Each success restarts the failure window, so that one event can't disable the endpoint. A server that fails every delivery with no `2xx` in between for a sustained period is a different matter: Anthropic sets its endpoint to `disabled` and records the `disabled_reason` `auto-disabled after sustained delivery failures`.